**Case Comparison: Two Readers Under One Parent Organization**

A company has two teams reading the Compliance API Activity Feed, each with its own key. Their circumstances lead them to different consumption patterns.

The reporting team launches a container every morning and discards it afterward. Its schedule is fixed, its workers are stateless, and loading the same time range twice does no harm. Those three traits point to window polling, in which each request names a range through `created_at.gte` and `created_at.lt`.

The monitoring team wants each activity ingested as soon after it occurs as possible, does not want to fetch pages it has already drained, and runs a database that survives restarts. That profile matches cursor-driven incremental reads: the client persists a cursor from one response and presents it on the next request. A developer on this team proposes splitting the cursor string to display a position on a dashboard. The idea is dropped, because cursor values are opaque and must not be parsed. The database stores the string whole and hands it back as received.

Separate keys and separate patterns do not give the teams separate capacity. The Compliance API limit is 600 requests per minute per parent organization, pooled across every key, every linked organization and every `/v1/compliance/*` endpoint. If the monitoring reader makes 100 requests in a given minute, 500 remain for the morning job and for any other Compliance API traffic under that parent. Should either team later call the session endpoints, the remote session endpoints add a second request budget on top of the shared one, whereas the local session endpoints do not.